Claude Code was used at IDC Research (IDC) by both product managers and engineers, according to Anthropic's October 28, 2026 article. Product managers built working prototypes with it before engineering started, which cut the time for a feature to reach engineering from months to weeks. Engineers used it to run tests in parallel, and a code review that once filled five days was done in about 30 minutes.